A process engineer exports temperature and pressure readings for a pump that seized at 3 p.m. The file looks calm from start to finish, but its last row is stamped 2 p.m. She is tempted to conclude that nothing unusual led up to the seizure.

The breakdown-diagnosis skill in Anthropic's Claude for Manufacturing plugin guards against this. It tells Claude to verify that the sensor window, the period of logged data pulled from before the failure, actually covers the event. If the export stops early, for example an hour before the failure, Claude must say so. The skill's reference is direct about the next step: "do not reason from adjacent data as if it were the event." It calls that mistake the highest-risk error available when working with the sensor window.